To keep a config file short, the developer of a crossword-clue generator stores one prefix, `https://auth.claude.com/v1/oauth/`, and appends a word for each step of letting customers approve billing. Three of the four addresses come out right. The one for the page that people open in a browser is wrong.

Claude Platform OAuth (in beta, so endpoints can change) puts only the client-authenticated `POST` endpoints under `/v1/oauth/`. The authorization endpoint, which is the approval page, has no `/v1` segment.

```text
Approval page (browser):  https://auth.claude.com/oauth/authorize
PAR (POST):               https://auth.claude.com/v1/oauth/par
Token (POST):             https://auth.claude.com/v1/oauth/token
Revocation (POST):        https://auth.claude.com/v1/oauth/revoke
```

PAR stands for pushed authorization request, the call that precedes the browser visit. Storing all four URLs in full removes the mistake.